Three people on Elena's team look after the same agent, which sorts maintenance requests for an apartment building. Before a planning meeting, she wants to see every version of that agent rather than only fetch the agent itself.

The Claude Managed Agents beta API has an endpoint for this, List Agent Versions. It uses the GET method, and the agent's identifier goes in the path in place of `{agent_id}`:

```
GET /v1/agents/{agent_id}/versions
```

Two neighboring endpoints look similar but do different jobs. Get Agent, at GET `/v1/agents/{agent_id}`, retrieves the agent, and List Agents, at GET `/v1/agents`, lists agents. The `/versions` segment at the end of the path is what distinguishes List Agent Versions, so Elena adds it after her agent's identifier to list that agent's versions.